**I'm new to this. One of our Plugins has a setting for a particular group about who it's meant for, and we don't want that setting anymore. How do I get rid of it with the Claude API?**

Use the Claude API's beta Remove Plugin Installation Setting endpoint. The setting you're describing is called an installation setting, which says which members a Plugin is for. Send a `DELETE` request:

```
DELETE /v1/organizations/plugins/{plugin_id}/installation_settings/{target}
```

This removes the Plugin's own installation setting for one RBAC Group, which fits your case. The same endpoint can also remove the Plugin's own setting for the whole organization. In both cases it is meant for a Plugin that the organization owns.